# Handoff memo: why our leaderboard job doesn't parse the whole reply

You're inheriting the job that asks Claude Sonnet 5.5, through the Claude API, to rank contest entries and return JSON. It requests the JSON in the prompt.

First, check whether structured outputs are available for this job, since they are the preferred route. The response text would then be JSON that matches our schema, with nothing to parse. The catch is that Claude Sonnet 5.5 could work out the ranking only in its thinking, and it can be less accurate when it skips thinking.

With JSON requested in the prompt, the model often reasons in the visible text and writes the JSON at the end. That JSON usually holds the right answer, yet a parser expecting pure JSON fails. A reply can look like this:

```text
First pass: {"top": ["B", "A"]}. Entry A has the bonus, so it moves up.
{"top": ["A", "B"]}
```

Our reader follows four rules:

1. It reads `text` blocks only, and it fails any response whose `stop_reason` is `"max_tokens"`.
2. It tries to parse a JSON value at each `{` or `[`.
3. After a successful parse it resumes at the end of that value, so the inner `["A", "B"]` isn't counted separately.
4. It keeps the last value found.

Please don't simplify this to a slice from the first `{` to the last `}`. Claude Sonnet 5.5 occasionally writes a draft, as above, and the slice would include both objects.

Also consider `xhigh` effort with adaptive thinking. The working moves into the thinking, the reply is nearly always JSON alone, and total output tokens stay about the same as at `high`.